**Exercise: predict what the hillclimb renderer displays**

Setup: a state in the hillclimb state schema (v2), used by the Claude API skill's eval report tooling to build `report.html`. It has a binary metric `correct` and a float metric `fluency`, both scored per example. Predict each result before reading on.

**a.** Case `refund-04` ran three reps (repeat runs) on variant B, and `correct` passed in two.
*Result:* the cell reads `67% (2/3)`. Binary metrics with `reps > 1` show the pass rate across reps.

**b.** The same three reps have `fluency` scores.
*Result:* the cell has the form `mean ± sd`, the format for float metrics.

**c.** A reader filters the table to the `test` split and then to one tag.
*Result:* the `% (n/N)` aggregate describes only the rows now listed. The renderer computes aggregates from `examples[].results` at render time instead of reading stored totals.

**d.** The run's `summary.json` holds a `train_score` for each variant, and no example's `scores` contains it. Where should an adapter put it?
*Result:* in `variants[].metrics`, the fallback for metrics with no per-row scores.

**e.** An adapter knows a split's score but has no interval or sample size. Is this a valid `SplitScore`?

```json
{ "score": 0.81 }
```

*Result:* yes. The type is `{score: number, ci_lo?: number, ci_hi?: number, n?: number, significant?: boolean}`, and `score` is the one field without a `?`. The renderer shows what is present and hides what is absent.